**I've been parsing these validation reports for a while and `manifest_error` is nearly always null. When does it get filled in, and should I match on its text?**

`manifest_error` is set only when nothing could be validated. In a Plugins API marketplace validation report, such as the one Validate Plugin Marketplace Archive returns to Claude Enterprise organizations, that happens when the repository or archive could not be read, or when `marketplace.json` is missing, malformed or over a limit. In every other case it is null, and problems with individual plugins appear in `plugin_errors` and `plugin_warnings`.

For program logic, use `manifest_error_code`, the stable identifier for the error, with values such as `marketplace_sync_manifest_not_found`. It is null whenever `manifest_error` is null.